Organizers using a PHP event-ticketing site can ask Claude to release held seats. The developer wants to refuse such requests during a presale without touching the seat-release function itself.

The tool runner (beta) in the Claude API PHP SDK allows a take-over, in which the application answers Claude's tool calls in place of the runner. After inspecting the yielded `$message`, the code pushes two turns:

```php
$runner->pushMessages(
    ['role' => 'assistant', 'content' => $message->content],
    ['role' => 'user', 'content' => $toolResults]
);
```

The function is stopped only when `$toolResults` contains a `tool_result` for every call that Claude made in that message. Pushing the assistant turn alone is not a refusal, because the tools still run and the seats get released. The developer should cap the number of turns too. Gating inside the run function and returning a "user declined" result is the alternative that works in every SDK.